**HTTP 502 or a failed start on the self-hosted Agent Proxy**

An HTTP 502 from Claude Code's self-hosted Agent Proxy can mean that the request needed a secret value that was unreadable, empty, or contained control characters. Every request that depends on such a value gets that refusal. A different symptom, a proxy that won't start, happens when the YAML listing of secret entries can't be parsed. An edit to that listing that seems ignored is waiting for a restart, because the proxy loads it at start only. That listing is the proxy's secrets file.